**`renames` and `forceRemoveDeletedPlugins` for retiring a Claude Code plugin**

`renames` accepts `null` as the value for a plugin's name, and that mapping is part of the nearest substitute for deprecation in a Claude Code plugin marketplace. No deprecation state exists for a plugin. In its place, the owner removes the plugin's entry from the `marketplace.json` catalog and maps the name to `null` in `renames`. Setting `forceRemoveDeletedPlugins` is an optional addition to those two steps.